Suppose an existing agent should build a DCF spreadsheet and revise it until a rubric is satisfied. In Claude Managed Agents (beta) with the Python SDK, this can be done in two steps: open a session on the existing agent and environment, then send it an event with the description and the markdown criteria held in `RUBRIC`. The event type is `user.define_outcome`.

```python
session = client.beta.sessions.create(
    agent=agent.id,
    environment_id=environment.id,
    title="Financial analysis on Costco",
)

outcome = {
    "type": "user.define_outcome",
    "description": "Build a DCF model for Costco in .xlsx",
    "rubric": {"type": "text", "content": RUBRIC},
    "max_iterations": 5,
}
client.beta.sessions.events.send(session_id=session.id, events=[outcome])
```